Ten minutes after setting Claude Code to work repeatedly on a data import script, Hamid notices that his instructions named the wrong file format. The loop he started with `/ralph-loop` sends the same prompt back on each round, so waiting will not fix the wording. He wants to stop it now.

The Ralph Loop plugin for Claude Code has a second command for this purpose:

```bash
/cancel-ralph
```

It cancels the active Ralph loop, and its documented usage is the bare command as shown. A way to cancel matters because of how the plugin works: its Stop hook blocks normal session exit and feeds the prompt back, and the `--max-iterations` limit is unlimited by default. After cancelling, Hamid can correct his prompt and start a new loop with `/ralph-loop`.